**A pairing session: adding refusal fallback to a Go agent**

Two engineers wire `betafallback.BetaRefusalFallbackMiddleware()` into a Claude agent. This beta middleware retries refused requests on a list of other models.

**Ana:** The fallback worked on turn one, but turn two went to the original model again. There's nothing in the logs.

**Ben:** We passed no state, so each request begins at the model we requested. Go is the one SDK that stays quiet about it; the other six log one warning. The state remembers which entry took over, and requests that share it start there.

```go
state := &betafallback.BetaFallbackState{}
opt := betafallback.WithBetaFallbackState(state) // pass with each request
```

**Ana:** How do I read the position?

**Ben:** Call `state.Index()`, and use `SetIndex()` to put a value back. C# calls it `Index` and Java `index()`. Python, TypeScript, PHP, and Ruby all expose `index`.

**Ana:** Next problem. A retry came back with `thread_fingerprint_mismatch`.

**Ben:** That request continued a message thread. A thread keeps one model. The middleware swapped `model` and kept `thread`, so the retry of the continue request couldn't succeed. Requests have to go without `thread`.

**Ana:** I never set it.

**Ben:** The tool runner did, because using a thread is its default. Turn the thread off on the runner whenever the fallback middleware is registered on the client.

**Ana:** So the changes are a shared state, no `thread` in our own calls, and the runner's thread disabled.